# Worked example: testing a deck's claims against its data

The `ib-check-deck` skill, part of the Pitch Agent plugin in Anthropic's `anthropics/financial-services` repository, includes a step called data-narrative alignment, in which Claude maps each claim to the data that is supposed to support it. Consider a hypothetical 30-slide pitch deck.

**Preparation.** Claude first extracts the text of all the slides into a file, where the skill's number-checking script can process it. The skill regards a deck of this length as too large to hold reliably in working memory. Each line keeps its slide number, because findings need attribution in the style of "$500M appears on slides 3 and 8, but slide 15 shows $485M".

**A trend statement.** Suppose slide 4 refers to "declining margins" and the supporting chart is on slide 7. The test is whether the chart really moves downward. The skill says that decks go wrong quietly at this point: someone edits the chart on slide 7 and forgets the narrative on slide 4.

**A market position claim.** Wording such as "#1 player" is compared with the revenue and share data. The skill's own illustration is a company described as "#1 in a $100B market" with $200M of revenue. Dividing $200M by $100B gives a 0.2% share, which the skill concludes is not #1.

**The report.** Data that contradicts the narrative is rated Critical and blocks client delivery, so such findings open the report. Had the deck contained no critical problems, Claude would be required to say so outright. The skill treats "no number inconsistencies found" as a finding and not as the absence of one.